A research assistant at a university lab has two Python scripts that list files uploaded to Claude. After an upgrade, the one with a plain `for` loop still works, and the one that pages by hand with `has_more` and `after_id=` is broken.

Version 1.2.0 (2026-08-27) of the Anthropic Python SDK changed `client.beta.files.list()`. It began returning `SyncPageCursor[BetaFileMetadata]` or `AsyncPageCursor[BetaFileMetadata]`, with `data` and `next_page`, and paginating with `page=` and `ids=`. These replaced `SyncPage` and `AsyncPage`, which had `data`, `has_more`, `first_id` and `last_id` and used `before_id=` and `after_id=`.

Iterating the result for auto-pagination was unchanged, which is why the first script survived. The simplest repair for the second is the same loop:

```python
for file in client.beta.files.list():
    print(file)
```

If she keeps manual paging, she rewrites it around `next_page` and `page=`.